**Why HKCU or `/etc/claude-code` settings may not apply in Claude Code**

On Windows or WSL, settings in user-writable HKCU or in WSL `/etc/claude-code` do not take over when an administrator's policy exists but is damaged. From version 2.1.282 (September 24, 2026), Claude Code blocked those locations from applying whenever the policy in HKLM or `managed-settings.json` was there yet could not be read or was invalid. The release recorded this as a change to Windows/WSL managed settings.